**Q: My import into Claude Desktop (Claude for Government) quit partway with "Not enough disk space to finish the import." If I retry, won't I get a second copy of everything that already came through?**

No. Conversations that already arrived are skipped when you run the import again, so a retry doesn't duplicate them.

The message means your disk filled up while the import was running. Free up disk space on the computer, then start the import again. For the import from Claude for Government Web, the web app, plan for 10 GB of free space. If the import keeps failing after you've made room, contact your administrator.